Security scanning for skills and plugins can't be enabled by a Claude Enterprise organization that uses customer-managed encryption keys (CMEK). Skills and plugins are therefore installed without a scan. The missing scan doesn't affect encryption: plugin versions in the Plugins API are encrypted with the customer's key. For each version, that covers the display name, description, version number, release notes, files, and list of components, such as its skills and commands.